**Cleanup script for old test files**

*After weeks of experimenting with Claude Managed Agents, our account has a pile of throwaway uploads. What call gets rid of one?*

Use the Files API Delete operation, addressed by file ID: `DELETE /v1/files/{id}`. The beta SDK method, in TypeScript syntax, is:

```ts
await client.beta.files.delete(id);
```

For a cleanup script, decide first how you gather candidates. `GET /v1/files` with no filter returns all files uploaded to the account, including ones you may still want. Adding `scope_id` narrows the list to files that one session wrote to `/mnt/session/outputs/`. If you're unsure about a file, check it with `client.beta.files.retrieveMetadata(id)` (`GET /v1/files/{id}`) before deleting it.